**`error.details.current_names` in the Claude Tag API**

`error.details.current_names` accompanies the `repository_renamed` error (status `400`) and gives the entry to send for a repository that you added to a Bundle under its former name. The Claude Tag API, in beta for Claude Enterprise organizations only, words the error this way:

```text
an entry is a repository's former name; `details.current_names` gives the entry to send
```

Replace the outdated entry with the name supplied there, and send the list again.